A retailer's operations team asks Claude for help by mentioning it in Slack channels. The developer of an activity dashboard wants a person's name beside each such conversation, but the user field comes back empty.

These are agent-owned sessions. In the Compliance API remote session list for Claude Enterprise (`GET /v1/compliance/apps/sessions/remote`), a Claude Tag session started by a Slack mention is an example of a session owned by an agent. On an agent-owned session, `user` is `null`, and `agent_id` carries the agent's ID, which has the prefix `cagt_`.

The field to check for a person is `started_by_user`. It identifies the human who started the session when one is recorded. It can therefore be `null` on a Claude Tag session, so the dashboard needs a fallback, such as displaying the `agent_id` alone.